A logistics company runs its shipment assistant on the Claude API and encrypts retained content with its own key. The platform engineer drawing the data-flow diagram wants to know whether any content can end up outside that key, and how he would learn of it.

The setup he uses is a customer-managed encryption key (CMEK). One case belongs on the diagram. In rare cases Anthropic preserves specific content beyond the standard retention window, and for CMEK organizations that content is re-encrypted outside the customer-managed key so the investigation can continue independent of the key. All other retained content remains under the customer's key.

Access Transparency makes this key movement visible. It writes a `cmek_preserve` event to the Compliance API Activity Feed, and that event is his record that the content was moved out from under his key.